A repository maintainer doing a cleanup pass reaches a plugin that another company wrote. He sees uneven spacing, and he also finds a sentence in a prompt that he would like to reword.

The two edits are treated differently. In `anthropics/claude-for-legal`, plugins under `external_plugins/`, where the CoCounsel plugin lives, are built and maintained by the vendor, under a policy given in the repository's `README.md`. Contributors should not change vendor-authored content without checking with the vendor first, so the rewording has to wait for that conversation.

The spacing is another matter. Whitespace normalization and formatting are usually fine, according to the repository's `CLAUDE.md`, because the vendor lands its changes via PR rather than mirroring a fork.